**Q: When Claude reads an image, what data do I get back? I need to map coordinates from a resized copy onto the original picture.**

Use the optional `dimensions` object, which exists for coordinate mapping. In the Claude Agent SDK for Python, a `Read` output of type `"image"` has a `file` object holding `base64` image data, `originalSize` in bytes, and its own `type` key for the MIME type: `image/jpeg`, `image/png`, `image/gif` or `image/webp`.

Inside `dimensions`, `originalWidth` and `originalHeight` give the original size in pixels, while `displayWidth` and `displayHeight` give the size after resizing. The object and each of its keys are optional, so guard against missing values.

```python
def width_scale(output: dict):
    dims = output["file"].get("dimensions") or {}
    original, shown = dims.get("originalWidth"), dims.get("displayWidth")
    return original / shown if original and shown else None
```